A site reliability engineer named Oluwaseun gets paged because Claude Code sessions behind his company's LLM gateway return `400` errors saying a field called `strict` isn't recognized in a tool definition. His first idea is a script that deletes unknown keys from every tool definition.

The actual cause is a missing header. Claude Code's tool-related beta headers pair with beta tool schema fields such as `strict` and `defer_loading`. When the gateway passes the body through without its header, the result is a `400` naming the tool schema field that wasn't recognized.

Oluwaseun doesn't need the script. He can configure the gateway to forward both the beta header and the body, or set this variable for Claude Code:

```bash
export CLAUDE_CODE_DISABLE_EXPERIMENTAL_BETAS=1
```

Forwarding both keeps the beta tool fields working through the gateway.